The ppt-template-creator skill in Anthropic's anthropics/financial-services repository warns that a template's content area does not always begin right after the subtitle placeholder. Many templates have a visual border, line or reserved space at that spot. Its recommended approach is to inspect Layout 2 or a similar content layout that has an OBJECT placeholder, and to take that placeholder's `y` position as the content start. In the skill's example, the subtitle ends at y=1.38" and the OBJECT placeholder starts at y=1.90", so the 0.52" gap is left empty.